Translation jobs arrive through a client portal that demands a login, and a small agency wants `claude-opus-5` to check for new ones. The quickest route seems to be the owner's laptop, already signed in as administrator, with a file-handling tool running beside the browser.

For the browser use tool (`browser_toolset_20260801`), that setup exposes far too much. Move the browser and the executor (your code that runs Claude's calls) into a dedicated container or virtual machine with minimal privileges, cut off from sensitive filesystems and internal networks. Isolate the file-handling tool the same way.

The normal starting point is a fresh browser profile holding no credentials. Since this portal can't be used logged out, create a dedicated low-privilege account in place of the administrator's, and keep a human confirming any action that changes the account.